**Need a quick Python printout like "spent X of Y" for a Claude Enterprise member. Shortest route?**

Loop over the effective spend limits from the Spend Limits API, meaning the caps that currently apply to members:

```python
client = anthropic.Anthropic()

effective_limits = client.beta.organization.spend_limits.effective.list(
    user_ids=["user_01AbCdEfGh"], period=["monthly"]
)

for effective_limit in effective_limits:
    scope = effective_limit.scope
    if scope.type == "user":
        amount = effective_limit.amount or "unlimited"
        print(f"{scope.user_id}: {effective_limit.period_to_date_spend} of {amount}")
```

The `or "unlimited"` covers a null `amount`, which means the member has no cap. Values are strings in minor units such as cents. `period_to_date_spend` is informational and can read `"0"` while the spend reading is temporarily unavailable. Use an Enterprise Admin API key with `read:spend_limits`.